**Q: Can't I rescue things by moving the breakpoint lower? Line one of my Claude API system prompt prints the request time, and I'd rather not restructure.**

Moving it won't help. Claude prompt caching keys on the exact bytes from the start of the rendered prompt up to each `cache_control` breakpoint. A timestamp interpolated into the system prompt header sits inside the prefix of every breakpoint that follows, so everything after it is uncacheable wherever you place the markers.

Fix the value's position. Per-request values such as timestamps, UUIDs and random IDs should be eliminated if you can do without them, or moved to the very end of the prompt. With render order `tools` -> `system` -> `messages`, the very end means the tail of `messages`, past the last breakpoint.